Which model should a cooking-school newsletter tool use so that its long seasonal guides can stop and carry on? It still runs on a model older than Claude Opus 4.8, and its requests to enable continuation are accepted, so the developer assumes that everything works.

Acceptance isn't full support. Resumable Messages, in beta with the header `resumption-2026-10-08`, let one assistant turn pause and finish in a later request. On the Claude API, Claude Opus 4.8 and Claude 5 and later models support them. Earlier models accept the request but can pause only directly after a server tool call or result, so a plain writing task without server tools has no such pause point.

Switch to a supported model such as `claude-opus-4-8` or `claude-sonnet-5-6`, and send `"resumption": {"type": "enabled"}`. A cloud platform might support fewer models than the Claude API.